**Which Claude Code attribute holds each part of a repository's identity**

Claude Code reads a repository's `origin` remote one time per session to label OpenTelemetry data, provided `OTEL_METRICS_INCLUDE_REPOSITORY=true` is set on v2.1.269 or later. For `https://github.com/example-org/example-repo`, that browser address, with no `.git` suffix, lands in `vcs.repository.url.full`. The owner or group `example-org` goes in `vcs.owner.name`, a key that is dropped for single-segment remote paths. The short name `example-repo` goes in `vcs.repository.name`. A host or URL shape recognized as `github`, `gitlab`, `bitbucket`, or `gitea` is reported in `vcs.provider.name`; other remotes get no provider key.